# Cost tracking in the Claude Agent SDK: TypeScript and Python compared

Both SDKs report the estimated running cost of a `query()` call in `total_cost_usd` on result messages. The code to read it differs in small ways.

TypeScript identifies a result by its `type`:

```typescript
import { query } from "@anthropic-ai/claude-agent-sdk";

try {
  for await (const message of query({ prompt: "Summarize this project" })) {
    if (message.type === "result") console.log(message.total_cost_usd);
  }
} catch (error) {
  console.error(`Session ended with an error: ${error}`);
}
```

Python checks the class, inside an async function:

```python
from claude_agent_sdk import query, ResultMessage
import asyncio


async def main():
    try:
        async for message in query(prompt="Summarize this project"):
            if isinstance(message, ResultMessage):
                print(message.total_cost_usd or 0)
    except Exception as error:
        print(f"Session ended with an error: {error}")


asyncio.run(main())
```

The `or 0` in the Python version exists because the field is optional there and must be checked for `None` before use.

Failure handling is parallel. After yielding an error result, a single-shot `query()` throws in TypeScript and raises in Python, so the loop body has handled that result before the handler runs. Neither language receives a result message when the connection or process fails.

Conversation resets, which restart the running totals when an app in streaming input mode sends `/clear`, `/reset` or `/new`, are signaled in the stream under different names:

| SDK | Reset message |
| - | - |
| TypeScript | `SDKConversationResetMessage` |
| Python | `ConversationResetMessage` |

Before Python SDK v0.2.137, the iterator dropped this message. An app on one of those versions tracks resets by counting the `/clear` turns that it sends.